**Q: We've got a whole stack of lease documents for one client, and separately there's one monster contract that goes on forever. Do these need two different summarization approaches with Claude?**

One approach covers both. The Claude Cookbook's summarization guide points to chunking with meta-summarization as particularly helpful in two situations: when there is a large number of documents, such as many that relate to the same client, and when a single document is very long. You split the text into smaller chunks, have Claude summarize each one separately, and merge those summaries into an overall one. For the multi-document case, the guide's Python example concatenates three related documents with `text = document1 + document2 + document3` and passes the result to `summarize_long_document(text)`, its chunk-and-combine function.